To keep scans predictable, a developer at a board game publisher keeps one list of known key names and drops everything else from each payload before his Claude checker looks for banned terms. A tool call with a banned term in its arguments passed untouched.

Half of his design suits Inference hooks (Claude Enterprise only). The protocol grows without breaking correctly written AI security servers, provided that they read the fields they know, skip the rest, and never reject a request over an unrecognized field or block type.

The filter went wrong inside `input`, where a tool's arguments sit. Those keys belong to the tool and aren't protocol fields, so the rule about skipping unknowns doesn't cover them. The scanner should ignore unfamiliar fields elsewhere in the frame and examine everything under `input`, whatever the argument names are.